**The recheck-lint skill (Redocly plugin for Claude)**

`recheck-lint`, a skill in the Redocly plugin on the Claude marketplace, is used when writing or editing Markdown in certain projects. The condition is that the project's `redocly.yaml` has either a `recheck` block or a `recheck/*` preset in `extends`. In such a project, the skill tells Claude to run this command on the touched files before committing them:

```
redocly recheck
```